**Q: What's the highest value I can give `CLAUDE_CODE_OVERLOADED_RETRY_MAX_DELAY_MS`? My notes say 64000.**

Your notes describe the limit before Claude Code 2.1.323. That release raised the maximum of the `CLAUDE_CODE_OVERLOADED_RETRY_MAX_DELAY_MS` environment variable from 64000 to 300000. On 2.1.323, Claude Code, Anthropic's agentic coding tool for the terminal, accepts a value as high as this:

```bash
CLAUDE_CODE_OVERLOADED_RETRY_MAX_DELAY_MS=300000
```

The 64000 ceiling was the maximum before that change, so check which version you run before relying on the larger number.